The scenario hierarchy check in the 3-statement-model skill, from Anthropic's financial-services repository, tests the order of a model's three cases. For absolute metrics, namely net income, EBITDA and free cash flow (FCF), it expects Upside > Base > Downside. Margins follow the same order: gross margin (GM%), EBITDA% and net income margin (NI%). For leverage, a credit metric, the order is inverted to Upside < Base < Downside.